**Some suspect parts got to our customer and my instinct is to sort out the defect first. Why does the `ncr-writeup` skill push the customer notice so hard?**

Because a clock is usually already running. According to the `ncr-writeup` skill in Anthropic's Claude for Manufacturing plugin, an escape (a nonconforming part that reached a customer) usually starts a contractual notification window, often 24 to 48 hours in automotive and aerospace. The skill holds that missing the window is a bigger problem than the defect itself. It distinguishes the two this way: "A defect is a quality event. A missed notification is a breach, and it is the thing that costs an approved-supplier status." The 24 to 48 hour range describes what is common, and the actual window comes from the customer's terms.